**Briefing: the Datadog plugin for Claude Code**

The Claude plugin marketplace on claude.com has a listing for a plugin named Datadog, at https://claude.com/marketplace/plugins/datadog. The plugin lets a person use Datadog directly in Claude Code.

**How it connects.** The link between Claude Code and Datadog is a Datadog MCP server, where MCP stands for Model Context Protocol. The listing describes that server as preconfigured.

**What it reaches.** Four kinds of Datadog content are named as things that users can query:

- logs
- metrics
- traces
- dashboards

The listing follows these four with the words "and more", so they are examples of the plugin's coverage and not a complete inventory.

**How queries are made.** Users query this content through natural conversation inside Claude Code.

**Release status.** The listing states, "This plugin is in preview." That status covers the plugin as a whole, including both the connection through the preconfigured Datadog MCP server and the conversational querying of logs, metrics, traces and dashboards.

**Other listing details.** The marketplace page offers a "View source" link for the plugin's source, and it showed an install count of 15,678.